**I ran `/context` in Claude Code on Amazon Bedrock and every single tool group says 0 tokens. Does that mean my tools are free, context-wise?**

No, those zeros come from a rejected counting request. Check your Claude Code version first. To count tokens per tool group, `/context` sends the tool schemas to the Amazon Bedrock count-tokens API. Before v2.1.196, those schemas carried fields that the count-tokens API doesn't accept, so Amazon Bedrock refused the request and each tool group was reported as 0 tokens.

The fix is to update Claude Code to v2.1.196 or later, then run `/context` again to see the tool group counts.